Once an MCP (Model Context Protocol) task is being processed or is waiting on input, it can switch between those two conditions or end, but it can never go back to its initial `submitted` status. The processing status is `working`, the waiting status is `input_required`, and ending means `completed`, `failed`, `cancelled` or `unknown`. The client or server running the task is required to stay on these paths. This is the task status lifecycle of SEP-1686, a 2025-10-20 proposal preserved as a record of the experimental tasks feature shipped in the `2025-11-25` specification.